DoorDash was thinking about the return on AI investment in knowledge work in two ways, co-founder and CTO Andy Fang explained to Boris Cherny on Office Hours. The first was raising the baseline: how much time the average person saves on tasks everybody needs to do. The second was identifying particular workflows to automate per department or domain, which he thought might end up more impactful. Fang admitted that in knowledge work the company was so early that it was in an exploration phase.